**We delete the refresh token and unlink automatically on any `invalid_grant`, since the token is dead anyway. Any downside?**

The token isn't always dead. With Linked billing in the Claude Platform OAuth beta, refreshes for a customer whose organization is suspended get `invalid_grant`, yet the same refresh token works again once the suspension ends. If you delete it or unlink, you throw away a link that would have recovered.

For a suspended organization, stop refreshing, keep the refresh token in your secret store, and don't unlink the customer. The error response doesn't reveal whether suspension is the cause. To find out, ask [Anthropic support](https://support.claude.com/en/articles/9015913-how-to-get-support), or your Anthropic account team if you have one, before you decide to link that customer again.